# Lab exercise: audit four machines before an SDK upgrade

The application on each machine builds its Anthropic client with no credential in code. It is moving to the Python `anthropic` SDK v2 or the TypeScript `@anthropic-ai/sdk` v1, both on Claude API version `2026-10-21`. These clients use only the first source that is set, in this order: `ANTHROPIC_API_KEY`, `ANTHROPIC_AUTH_TOKEN`, the profile named by `ANTHROPIC_PROFILE`, the workload identity federation variables, and finally the active profile on disk (the one in the `active_config` file, otherwise `default`).

**Machine A** exports `ANTHROPIC_API_KEY` and `ANTHROPIC_AUTH_TOKEN`. The client authenticates with the API key and leaves the token unused. Both SDKs log a warning about this, once.

**Machine B** runs Python, has federation variables set, and has an `active_config` file. SDK v1 chose the active profile here, as it also did when `ANTHROPIC_CONFIG_DIR` was set. SDK v2 chooses federation. Setting `ANTHROPIC_PROFILE` keeps the profile in use.

**Machine C** runs TypeScript with federation variables and an active profile on disk. SDK v0 ranked the active profile first, and v1 ranks federation first.

**Machine D** runs TypeScript with neither key nor token variable, and its `ANTHROPIC_PROFILE` points to a profile that was deleted. SDK v0 skipped the missing profile. In v1 the first request throws an `AnthropicError`. A startup call to `loadConfig()` with no argument applies the same order and throws the same error.

**Follow-up.** If the code on any of these machines passes a credential directly, the lookup never runs, and the client reads no other credential from the environment or the disk.